# Design Note: Emitting `iss` from an Authorization Server for MCP

**Context.** This note concerns an authorization server, the component that issues access tokens for use at a Model Context Protocol (MCP) server over an HTTP-based transport. It follows the MCP authorization specification, version 2026-07-28. The `iss` parameter, defined in RFC 9207 Section 2, identifies the issuer in an authorization response.

**Decision.** The server includes `iss` in every authorization response, both successes and errors, and its metadata contains this field:

```json
{
  "authorization_response_iss_parameter_supported": true
}
```

**Reasons.** Including `iss`, error responses included, is a SHOULD in this version of MCP. Advertising it is a MUST for any server that includes it, so the two belong together. A future revision is expected to raise inclusion from SHOULD to MUST, and implementers are encouraged to emit and validate `iss` now to ease that transition.

**Consequences for clients.** Setting the field to `true` changes how MCP clients treat a missing parameter: they reject any response that arrives without `iss`. With the field `false` or absent, a response without `iss` lets the client proceed. Rejection will stay keyed on `authorization_response_iss_parameter_supported` until the future revision defines the upgrade path. Once the field is `true`, each code path that produces an authorization response therefore needs to add `iss`.

**Error paths.** Clients validate error responses in the same way as successful ones. If `iss` does not match the issuer that the client recorded from the server's validated metadata, the client MUST NOT act on or display `error`, `error_description`, or `error_uri`. An error response with the wrong `iss` value consequently never shows its explanation to the user.